**Q: The token count for my advisor-enabled request didn't seem to reflect the advisor at all. I'm on Python, and a colleague uses the CLI. What are we missing?**

For a Claude request that carries the beta advisor tool, token counting returns only the input tokens of the executor model's first iteration. To get a rough figure for the advisor, count the same messages again with `model` set to the advisor model:

```python
client.beta.messages.count_tokens(
    model="claude-opus-5-6",
    messages=messages,
)
```

Here `messages` is the list from your real request. Your colleague's CLI equivalent is `ant beta:messages count-tokens`. TypeScript uses `client.beta.messages.countTokens()`, and over raw HTTP the call is `POST /v1/messages/count_tokens`. Treat the result as an estimate.